`Organization policy` is a line in Claude Code's `/status` output that gives the cause when the policy fetch is blocked and `HIPAA` doesn't appear for a Claude Enterprise organization with the HIPAA configuration. Outside a session, this command shows the same line:

```bash
claude doctor
```

There the line says where Claude Code loaded the policy from or why the policy didn't load. To fix a blocked fetch, allow `api.anthropic.com` through your proxy, then restart Claude Code.